**Unblocking a device that can't use the OS identity broker**

Some devices in a Claude Desktop on 3P deployment with Microsoft Foundry may be unable to satisfy the OS identity broker's requirements, which leaves their users unable to finish Entra ID sign-in through the broker flow. Such a device can sign in through the system browser instead. Make the change for that device by replacing `broker` with `browser` in `inferenceFoundryAuthFlow`.